**Task on my dev box should take about four hours. Can I send the prompt and shut the laptop right away?**

Wait a little first. In a Claude Desktop SSH session with a Claude account, Desktop signs Claude Code in on the remote machine, and the task waits or stops if that sign-in expires. For a task that needs six hours or less, send your last message, let Claude start responding, and then wait two minutes before you close the laptop or quit Desktop. Those two minutes give Desktop time to renew the sign-in. Count them from the moment Claude begins to respond, not from when you press send. A task longer than six hours needs Desktop to stay running and connected instead.